The `thinking-binding-controls-2026-08-01` beta makes a Claude response include `input_transformations`, the field that reports replayed thinking blocks the API dropped. If the beta name is not sent, or never reaches the platform, the field is absent and drops happen silently. An absence of reported drops in that situation proves nothing about whether the conversation history is clean.

```
anthropic-beta: thinking-binding-controls-2026-08-01
```